Cost for each design option can come from NetSuite standard cost, Infor M3 last purchase price, or estimates. Format and precedent come from earlier trade studies, alongside the plant's own memo template, which the onboarding skill captures under `## Plant context`. Constraints are read from a Microsoft 365 requirements document, analysis results arrive per option, and the matrix itself is an Excel file, a Word file or something defined in conversation. These are inputs to trade-study-report, a Claude for Manufacturing skill.